The ElevenLabs plugin for Claude lets a user edit ElevenAgents agents, the AI voice and chat agents in an ElevenLabs workspace, directly from the chat. Its Claude marketplace listing names four things that can be updated: prompts, voices, languages and first messages. The plugin works by connecting Claude to the user's ElevenLabs workspace after a sign-in with ElevenLabs.